**I assumed the RAG part of Claude Academy's Bedrock course would be nothing but embeddings. Is keyword-style search or reranking in there at all?**

Both are included, and embeddings are just one topic among several. The "Retrieval Augmented Generation" (RAG) section of Claude with Amazon Bedrock starts with an introduction, text chunking strategies and text embeddings. It then presents the full RAG flow and has a separate lesson on implementing it.

The second half goes beyond embeddings. There is a lesson on BM25 lexical search, followed by one on a multi-search RAG pipeline. Reranking results and contextual retrieval are the final two lessons, and a quiz on Retrieval Augmented Generation closes the section.